# Which beta headers does this request need? A checklist for inline tools and MCP

Mid-conversation tool changes on the Claude API are made by appending `role: "system"` messages that hold `tool_addition` or `tool_removal` blocks. A change is *by value* when the block contains the full definition and *by reference* when it only names a tool. Because those messages stay in the history, the headers a request needs depend on what the history contains as well as on the current turn. Run through these checks when you build the header list.

1. **The conversation changes tools by value or by reference.** Send `inline-tools-2026-09-15`. It handles both kinds, so `mid-conversation-tool-changes-2026-07-01` is unnecessary beside it. Placement rules are identical under the two betas; for example, neither allows a tool change directly after a paused assistant turn.
2. **A message once defined a tool whose dated `type` needs its own beta header.** Keep that header on every later request of the conversation. Replacing or withdrawing the tool does not lift this, since the definition remains in the history.
3. **An MCP connector server is added by value.** Add `mcp-client-2026-09-15` next to the inline tools header. The `definition` may then be an `mcp_toolset`, and the connection details remain in `mcp_servers`.
4. **The list still contains `mcp-client-2025-11-20`.** Use `mcp-client-2026-09-15` in its place, because the newer beta includes the older one. It is available on the Claude API and on Claude Models on Google Cloud (Anthropic managed).
5. **An assistant message in the history has an `mcp_tool_listing` block**, the block that records a tool list fetched from a server. Send `mcp-client-2026-09-15` on every request carrying one, and return the message as it came. Later requests then reuse that list rather than querying the server again.